A freelance developer maintains a menu translator for a restaurant group and a stock-alert bot for a bookshop. Each client has its own AWS account, and he keeps hunting through the Claude Console sidebar for a way to hop between them.

No such control exists: the Claude Console does not support organization switching for Claude Platform on AWS. Access is federated through AWS IAM, and signing in from the AWS Console scopes the session to one Claude Platform on AWS organization. To move from the restaurant group to the bookshop, he signs out of the Claude Console, then reauthenticates through the AWS Console using the IAM role for the bookshop's AWS account. Returning to the restaurant group's organization takes the same steps with that account's role.